**Q: I'm switching our Claude Code `command` plugin to link mode. The output folder has a few symlinks and the plugin uses npm packages. Anything to check first?**

Check both. With `"mode": "link"`, the install fails if any top-level entry of the directory your command prints is a symlink whose target lies outside that directory. Keep top-level symlinks pointing inside it.

For the packages, Claude Code skips the Node.js package dependency install for link-mode plugins. Nothing will fetch them for you, so the printed directory must already include `node_modules` with the packages the plugin needs. A `command` source expects the complete plugin to be in the directory by the time the command exits, and in link mode the dependencies are part of that.